**Q: How far back does Anthropic's Java SDK go? I'm writing up our dependency history and want the first release dates.**

The Anthropic Java SDK (the `anthropic-sdk-java` repository) started with version 0.1.0-alpha.1 on 2024-12-09, which held the initial commit. Several alpha versions followed through December 2024 and January 2025, ending with 0.1.0-alpha.10 on 2025-01-29. Version 0.1.0, the first without an alpha label, came out on 2025-01-31. Its one listed feature was a set of client helpers for discriminated union variants that have one required property. A discriminated union is a type that can hold one of several alternative shapes, called variants, and the helpers covered the variants with a single required property.